After two weeks with a review plugin, a game developer named Ines has an opinion about how it words its findings. She would like the people who make it to read her exact words, and she also wonders whether grumbling in a session might be passed along without her asking.

Verity by Codacy, the Claude marketplace plugin she uses as a pair programmer for her coding agent, has a component called `feedback` for this. It sends the user's feedback about Verity to the Verity team, verbatim, so her comments arrive as she wrote them. Its listing attaches a condition: "Use only when the user explicitly asks to send feedback." A passing complaint is not such a request. To reach the team, Ines states clearly that she wants to send feedback and gives the text.